**What the Zoom plugin credits to the React SDK for Zoom video**

Participant state that is managed automatically heads a list of five benefits in the React hooks reference of the Zoom plugin, a Claude plugin kept under partner-built/zoom-plugin in anthropics/knowledge-work-plugins. The list continues with hooks that keep their references stable, complete TypeScript type definitions, the option to run next to the core `@zoom/videosdk` package, and components that take standard React props. The package credited with all five is `@zoom/videosdk-react`.